# How to prepare a pull request for the Claude Cookbooks

The Claude Cookbooks, kept in the anthropics/claude-cookbooks repository on GitHub, provide code and guides that help developers build with Claude. The repository's CONTRIBUTING.md sets out what a pull request (PR) should look like. These steps follow it.

**1. Limit the PR to one thing.** The guide asks for one feature or one fix per pull request. A new notebook and an unrelated bug fix therefore go in two separate PRs.

**2. Run the validation suite on your machine.** It has two commands. The first checks all notebooks, and the second runs pre-commit on all files:

```bash
# Check all notebooks
uv run python scripts/validate_notebooks.py

# Run pre-commit on all files
uv run pre-commit run --all-files
```

Here `uv` is the package manager that the guide recommends. The pre-commit hooks format code with ruff, a Python linter and formatter, and validate notebook structure.

**3. Write the title in conventional commit format.** This is the pattern that the guide also prescribes for commit messages, `<type>(<scope>): <subject>`. The type is one of `feat`, `fix`, `docs`, `style`, `refactor`, `test`, `chore` or `ci`. One of the guide's commit examples shows the shape: `docs(readme): update installation instructions`.

**4. Cover four points in the description.** State what changes you made, why you made them, how to test them, and the numbers of any related issues.

**5. Stay responsive after submitting.** When reviewers leave comments, the guide asks you to address them promptly.